**Telling Claude Code what you want built**

To get a change made in a project, describe it in everyday language and include as much detail as you can. That description is your Claude Code prompt, and entering it works like a conversation with any other AI assistant. Detail here means things such as where a new control should appear, how much of the app the change affects, and which existing design it has to fit.